Rafael runs the platform team at a logistics software company. His rule is to build only on features that have reached general availability, and his developers have a list of agent tools they want to use.

On February 17, 2026, Anthropic graduated five tools to general availability on the Claude Platform: code execution, memory, programmatic tool calling, tool search, and tool use examples. The stated purpose was to help agents perform better across token-intensive tasks, meaning work that pushes large amounts of text through the model. The announcement came with the release of improved web search and web fetch tools, and Anthropic said all of them were available on the Claude Platform from that date. Rafael can clear those five tools under his rule, and Anthropic directs developers to its API documentation to get started.